Forgetting a single export in a new terminal can cost a credential. A developer who starts an `ant beta:worker` command there, with no `ANTHROPIC_BASE_URL`, may have the `ant` CLI contact `api.anthropic.com` in place of the self-hosted Claude Managed Agents server, and any key in the request goes to that host too. Running `export ANTHROPIC_BASE_URL=https://cma.example.com` afterward sends later worker commands to the server. The credential that the worker already sent, its environment key, has to be replaced.